A craft brewery has one tool server for fermentation tank readings and is about to add another for distributor invoices. Reusing the login configuration that already works looks like the quickest route.

With self-hosted Claude Managed Agents and Keycloak, that shortcut is unsafe. Keycloak accepts the workload authorization grants that the deployment signs without checking their `resource`, and in a shared realm one MCP server can get a token that another accepts. A dedicated realm takes the place of that check: each realm serves only one deployment's agents and one MCP server with one tenant. The invoice server therefore gets a realm of its own, and a second deployment would need one too.

The deployment's operator has a part in this as well. For each realm, the operator lists only that MCP server's full URL, and no other server may sit under that URL's path.